**Practice exercise: find the gaps in a plan for thinking with tools**

A developer writes this plan for a trip-booking agent on the Claude API:

> "The prototype ran on `claude-sonnet-4-6`. For launch we switch to `claude-opus-5-5`, copy the `thinking` field as is, leave `display` unset, and attach our flight and hotel tools. Nothing else needs review."

Thinking lets Claude reason before it answers. The `thinking` field configures it, and `display` concerns how much of the reasoning is shown. Both models support the feature. List what the plan overlooks, then compare your list with the answers.

**Answer 1: the copied field.** Every model has its own behavior for every value of `thinking`. The developer needs to confirm what `claude-opus-5-5` does with the value, since results from `claude-sonnet-4-6` don't settle it.

**Answer 2: the unset display.** Display has defaults, and the plan never says which one applies or whether it suits the product. This is a question of what users see. The bill is identical for all `display` values.

**Answer 3: limits.** Using thinking brings limits that apply to the request, and the plan doesn't check its requests against them.

**Answer 4: the tools.** Adding tools creates a loop of calls and results, and thinking inside that loop raises four topics: the blocks that the application sends back, changes made partway through a turn, tool choice, and the places where thinking appears. The plan covers none of them.

**Extra credit: spend.** The plan has no cost control. A task budget tells Claude how many tokens the agent loop has, as a target and not a cap, while `max_tokens` is a hard limit on each request.